`client.beta.sessions.events.list` and `client.beta.sessions.events.stream` are the two Anthropic TypeScript SDK methods for reading the events of a beta Managed Agents session. The `list` method calls `GET /v1/sessions/{session_id}/events` and returns `BetaManagedAgentsSessionEventsPageCursor`. The `stream` method calls `GET /v1/sessions/{session_id}/events/stream` and returns `BetaManagedAgentsStreamSessionEvents`. Both take `sessionID` as the first argument.

```
client.beta.sessions.events.list(sessionID, { ...params }) -> BetaManagedAgentsSessionEventsPageCursor
client.beta.sessions.events.stream(sessionID, { ...params }) -> BetaManagedAgentsStreamSessionEvents
```